**Remote plugins still updating despite the device's `DISABLE_AUTOUPDATER`**

Plugins and their hooks can change without a prompt on a Linux or macOS SSH host, or in WSL, even when the user's device has `DISABLE_AUTOUPDATER` in its managed settings. That device setting has no hold on these updates, which Claude Code performs from version 20.3155.0 of Claude Desktop on third-party (3P), or from 19.39161.0 with the Enterprise Admin Console. What does stop them is a Claude Desktop key: `disableAutoUpdates` as `true`, `disableNonessentialTelemetry` as `true`, or `userPluginMarketplacesEnabled` as `false`.